**Installing the Anthropic Python SDK for your platform**

The Anthropic Python SDK is the library that lets Python programs call the Claude API. It offers a synchronous client, an asynchronous client and streaming. Beyond the Claude API itself, it has integrations for five platforms: Amazon Bedrock, Claude Platform on AWS, Microsoft Foundry, and two forms of Claude Models on Google Cloud, one Anthropic managed and one Google managed.

Check the interpreter first, because the SDK needs Python 3.10 or newer. The base package is named `anthropic`:

```bash
pip install anthropic
```

Platform support mostly arrives through pip extras, which are optional dependency groups named in square brackets after the package. Pick the line that matches where you reach Claude:

| Where you reach Claude | Install command |
|---|---|
| Amazon Bedrock | `pip install "anthropic[bedrock]"` |
| Claude Platform on AWS | `pip install "anthropic[aws]"` |
| Claude Models on Google Cloud (Google managed) | `pip install "anthropic[vertex]"` |
| Claude Models on Google Cloud (Anthropic managed) | `pip install "anthropic[google_cloud]"` |
| Microsoft Foundry | `pip install anthropic` |

Both AWS and Google Cloud appear twice in the table, so the cloud's name alone doesn't settle the choice. On AWS, decide whether you mean Bedrock or Claude Platform on AWS. On Google Cloud, decide whether the offering is managed by Google or by Anthropic. Microsoft Foundry is the exception in the other direction: its support ships inside the base package, and no bracketed extra has to be added.